**Troubleshooting: Claude read a labeled file or email**

*Applies to sensitivity label blocking, a beta for Claude Enterprise plans that blocks content by Microsoft Purview label.*

**Symptom.** A file or email carries a label you meant to block, yet Claude worked with its content.

**Is the exact label on the list?** Open "Blocked sensitivity labels" in Organization settings > Data and privacy. Sublabels count separately, so confirm that the specific label or sublabel is there.

**Has enough time passed?** Give a freshly applied label a few minutes, and a list change 30 minutes, before retrying. Microsoft decides when labels get recorded, including ones from library defaults and auto-labeling policies. Claude can read the item until then.

**Does Microsoft report the label?** Claude matches your list against the label Microsoft reports or the one stored in the document or attachment, so unlabeled and mislabeled content may get through. The Microsoft 365 connector can't block a label that isn't reported. Ask your Microsoft 365 admin to check co-authoring for files with sensitivity labels, PDF and video support, and the email scope of each label in Purview.

**How did the content reach Claude?** Files attached in chat, projects, or Cowork aren't checked, and neither are local files in Cowork. Pasted, typed, or quoted text isn't checked either. That includes a passage copied from a blocked document and an unlabeled reply, forward, or draft quoting a blocked email.

**What kind of item is it?** Text files, images, archives, and email messages saved as files fall outside the check. Images, text files, attached emails, and cloud links attached to a message are covered only by that email's own label. When Claude moves, copies, or deletes a folder, the files inside go unchecked.